**Product features that mitigate AI fabrication**

Generative AI can fabricate because it produces text from what usually comes next, a process called Next Token Prediction. Certain product features were built with the specific purpose of moving this limitation further out, which makes them mitigations. Claude Academy's lesson on the topic, part of the AI Capabilities and Limitations course, names four examples: the generator-verifier pattern (also described as generator-verifier loops), constrained generation, uncertainty signaling and citations.